Values left in a shell can reach the self-hosted Claude Managed Agents server through Docker Compose and end up used for model calls. Clear them before running any rollback command:

```bash
unset ANTHROPIC_BASE_URL ANTHROPIC_API_KEY ANTHROPIC_AUTH_TOKEN
```

Stacks built from extra Compose files need all of them named, `docker-compose.yml` and any `docker-compose.override.yml` among them, in `COMPOSE_FILE`. An example is `export COMPOSE_FILE=docker-compose.yml:docker-compose.egress.yml`. A stack with a custom project name also needs that name exported, as `COMPOSE_PROJECT_NAME`.